**Planning memo: spending limits for a research agent on Claude Managed Agents**

To: engineering leads
Subject: model prices and a per-session cap

**Prices to plan with.** Our spreadsheet still carries a September step-up for Claude Sonnet 5, and that row should be deleted. On August 10, 2026, the introductory rate of $2 / $10 USD per million tokens (MTok) became the standard price. The increase to $3 / $15 that had been scheduled for September 1, 2026, was called off. Claude Opus 5 (`claude-opus-5`) launched on July 24, 2026, at $5 / $25 USD per MTok, matching Claude Opus 4.8. It came with a 1M token context window, 128k max output tokens, and thinking on by default.

**The cap.** Session budgets arrived on August 7, 2026. A budget is a hard limit on one session's spend, and it is priced at public list rates. Mind the unit, because the amount is in cents: `"500"` is $5, so our proposed $40 limit is written `"4000"`, and `"40"` would allow only 40 cents. Setting the budget on a deployment applies it to each session that the deployment starts.

**What operators will see.** A session at its limit pauses with the `budget_reached` stop reason and starts no new model requests. An operator resumes it by changing the budget or by removing it.

**Inference location.** Also since August 7, 2026, an agent's `model` object has accepted `inference_geo` at creation time to control where inference runs, and a single session can override it. Anyone who plans to set it should first check the data residency page for the available geos and their pricing.